**Connectors for call prep in Claude Cowork**

Connectors let Claude work directly with a user's systems, and call prep in Claude Cowork calls for one connector per tool that Claude should use. The tools to connect are Salesforce, Google Drive and, optionally, Apollo. Apollo surfaces recent intent signals and contact changes so that the prep sheet is current. Permissions and access stay under the user's control.